**My plugin's hook calls a script bundled with the plugin. It works on my laptop with the full path typed out, so I figure that's fine to ship?**

It isn't, by the guidance in Anthropic's create-cowork-plugin skill from the knowledge-work-plugins repository. For portability, that skill says to always use the `${CLAUDE_PLUGIN_ROOT}` variable for paths inside a plugin and never to hardcode paths. It applies the rule to intra-plugin path references in hooks and MCP configs, namely script paths in `hooks/hooks.json` and local server paths in `.mcp.json` at the plugin root. Rewrite the script reference in your hook so that it uses `${CLAUDE_PLUGIN_ROOT}` in place of the absolute path from your machine.